**Sending a short-lived token to a managed MCP server**

An administrator whose MCP server expects a token in a request header should not write that token into the server's `headers` setting. In Claude Desktop on 3P, `headers` holds only values that aren't secret. The token comes from a helper program instead: an executable whose output on stdout is one flat JSON object containing the request headers. The administrator names that program in `headersHelper` on the server's `managedMcpServers` entry, as this macOS and Linux fragment does:

```json
"headersHelper": "/opt/corp/bin/corp-sso-token"
```